**Q: Short version please: which MCP client/server version mixes break?**

Two of the nine. Model Context Protocol revision `2026-07-28` sorts implementations into modern (version, identity and capabilities sent as per-request metadata, `2026-07-28` and later), legacy (an `initialize` handshake, `2025-11-25` and earlier) and dual-era (both). The failing pairs are a modern client with a legacy server, and a legacy client with a modern server. Modern with modern works, and legacy with legacy works according to the legacy revision. Any pairing in which the client, the server or both are dual-era also works, so making either side dual-era removes the mismatch.